You select a workspace on the Claude Console Workspaces page, look under **Data retention**, and **Cases, transcripts** isn't there, or it lists a bucket you didn't choose. Don't send real traffic yet. The same pause applies when the bucket holding Sealed Safety Data (prompts, responses and model reasoning in Anthropic's encrypted format) was already in use by another workspace. When checking an Enterprise Frontier Safeguards setup on Claude Platform on AWS, where the feature is in beta, both findings go to your Anthropic account team first.